**Questions and answers: deals, activity and search across three CRMs**

These answers come from the field mapping in crm-of-record.md, the shared file that tells skills in Anthropic's Small Business plugin how to read a business's one CRM.

*Which fields describe a deal?* HubSpot Deals use `dealname`, `dealstage`, `amount` and `closedate`. Salesforce stores deals in the `Opportunity` object with `Name`, `StageName`, `Amount`, `CloseDate`, `NextStep` and `IsClosed`. Zoho CRM Deals use `Deal_Name`, `Stage`, `Amount` and `Closing_Date`.

*How does a skill find the company behind a deal?* HubSpot supplies the associated company. Salesforce resolves it through `AccountId` → `Account.Name`. Zoho has `Account_Name`, a lookup from which the skill reads `.name`.

*Where is a call or meeting recorded?* HubSpot takes a note on the contact timeline. Salesforce takes a `Task` for a call or email and an `Event` for a meeting, with `WhoId` set to the contact and `WhatId` set to the opportunity. Zoho accepts a record in `Calls` / `Tasks`, or a Note.

*What performs a free-text search?* HubSpot has `search_crm_objects`. Zoho has `searchRecords`, with `executeCOQLQuery` for selective requests. Salesforce takes three calls: `discover` for "search records", then `describe`, then `dispatch_readonly`. Selective Salesforce requests use SOQL, its query language, through the query operation in that same sequence.

*Why does a simple Zoho query return a syntax error?* COQL, Zoho's query language, requires a `where` clause in every query. This one fails with `SYNTAX_ERROR: missing clause`:

```
select Deal_Name, Amount from Deals limit 12
```

The file's advice is to supply a permissive condition such as `where Amount > 0` or `where Lead_Status != 'Not Qualified'` and not to conclude that the query is malformed.